A pulmonologist in California is about to prescribe home oxygen. An earlier claim of his was denied, and this time he wants to know Medicare's conditions before the patient leaves the office.

Pre-service coverage verification is a use case of the CMS Coverage connector in Claude. Providers use it to check Medicare Part B coverage and medical necessity requirements before performing procedures or prescribing equipment, which helps avoid claim denials and helps patients understand their coverage. He can ask, "What are the medical necessity criteria for home oxygen therapy in California?" The prior authorization specialist down the hall can use the same connector to research coverage criteria, medical necessity requirements and documentation standards for authorization requests. Neither of them will find Part D formularies or Part A inpatient hospital coverage there.